Supplying a meeting password and the user's email address when joining an embedded Zoom meeting is done with the `password` and `userEmail` fields. The Zoom plugin's longer Component View example includes them next to `sdkKey`, `signature`, `meetingNumber` and `userName`, which are the only four fields in its quick start. All of them go in the object passed to the Zoom Meeting SDK's `client.join()`.

```javascript
await client.join({
  sdkKey: SDK_KEY,
  signature: signature,
  meetingNumber: '123456789',
  password: 'password',
  userName: 'John Doe',
  userEmail: 'john@example.com'
});
```